**Q: We run our agent in auto mode. Can a hook tell the permission classifier something about what a tool call returned?**

It can in the TypeScript version of the Claude Agent SDK, v0.3.236 or later. A `PostToolUse` callback may return `classifierContext` inside `hookSpecificOutput`. The value is a short note about the tool call's result, addressed to the permission classifier that auto mode uses. A length cap and a synchronous-only rule apply to the note.

Be careful about what you relay. Your callback runs in your application's own process, so the classifier may weigh a user statement passed along in the note as user intent. The field is different from `additionalContext`, which appends information to the tool result itself.